**Report by project tag: what it leaves unassigned**

A report by project tag in the Usage and Cost Analytics API counts project tags and nothing else. If a chat outside any project carries a tag, its cost still appears with no value. Take a $200 USD project and a separate $50 USD chat, each with `cost_code` set to `CC-4410`. This report gives `CC-4410` $200 USD. A report with chat and session tags, in beta for eligible Claude Enterprise organizations, gives it $250 USD.